An MCP server that is partway through an interaction sometimes needs information that only the user can supply, such as a GitHub username. The server needs a way to ask for it dynamically, from inside another server feature, while the client application stays in charge of how the user is prompted and what data is shared. In the Model Context Protocol (specification version 2026-07-28), the standardized mechanism for this need is called elicitation.